# Making the Claude Code sandbox mandatory on laptops

Mei, a platform engineer at a game studio, worries that a command run by the coding agent could change files far outside a project. The Claude Code sandbox addresses this by isolating each shell command at the operating system level, so commands change only files in the project folder unless an exception is approved.

Anthropic's enterprise guide to securing coding agents gives her two levels in managed settings. The baseline level, a starting point, turns the sandbox on for all local sessions with `sandbox.enabled`. The locked level, which developers cannot change, closes the ways around it: `failIfUnavailable` means Claude Code does not run without the sandbox, and `allowUnsandboxedCommands: false` rules out retrying a command unsandboxed.